**Which limit applies where: networking, budget, tools, policies**

Four kinds of setting divide between two parts of an agent. Tool set and permission policies limit both parts. Environment networking is listed for the part that executes `bash` and file tools. The budget you set is listed for the part that runs on Anthropic's servers. In Claude Managed Agents (beta), the first of those parts is the sandbox, and the second is the agent loop, which is deliberately kept outside it.